A front-end designer testing a checkout flow kept staring at a half-drawn page beside her code, unsure whether it was slow or stuck. To step back a screen or to stop a load, she opened the site in a separate browser.

The live preview in Claude Desktop's Code tab was improved for this in v1.18286.0 (2026-07-02). It began reporting connection and loading status, including two awkward cases: a page that arrived but never finished loading, and a server that overloaded itself with requests. The status told her which situation she was in.

The preview also gained browser-style Back, Forward, and Reload/Stop controls, so she could walk through the checkout steps and halt a load in place. When too many previews had piled up, she could close the other preview tabs.